A logistics firm's platform has roughly two hundred endpoints, and the integration engineer is about to register each one separately for Claude. The `build-mcp-server` skill in the mcp-server-dev plugin advises against that: for an API with dozens to hundreds of endpoints, listing every operation as an MCP tool floods the context window and degrades model performance. It recommends Pattern B, search + execute, which exposes just two tools:

```
search_actions  — Given a natural-language intent, return matching actions
                  with their IDs, descriptions, and parameter schemas.
execute_action  — Run an action by ID with a params object.
```

The server holds the full catalog internally. Claude searches for what it needs, picks an action, and executes it by ID, so the context stays lean even though the whole API remains reachable.